`id` is the field that identifies the group in a response from the Claude API's Get Compliance Group endpoint (`GET /v1/compliance/groups/{group_id}`). Its type is string, and its content is the group identifier written as a tagged ID. A sample value is `rbac_group_012rppKaSVsmTo6NqRDXQXNF`, which appears in the JSON body like this:

```json
"id": "rbac_group_012rppKaSVsmTo6NqRDXQXNF"
```